**One of my variants jumped to a score I don't quite believe, and I haven't finished digging into it. I'd like people opening the hillclimb report to see a caution on it. Is there a built-in way, or should I just put a note in the description?**

A dedicated field exists for this. In the hillclimb/v2 `state.json` schema, a `Variant` (one version being compared) accepts an optional `suspicious` object of the shape `{ note: string }`. Once it is set, the renderer that produces `report.html` shows a WARNING badge with a tooltip for that variant.

```json
{
  "id": "v3",
  "suspicious": { "note": "Large jump in score, cause not yet confirmed" }
}
```

Leave the field off variants that need no flag.